**Q: We run the Claude Office add-ins on Amazon Bedrock, so I assumed nothing from Anthropic needed to be reachable. Can I block `pivot.claude.ai`?**

No. `pivot.claude.ai` hosts the Claude for M365 add-in and is required in every configuration. In a third-party (3P) deployment like yours, where users sign in with Microsoft Entra ID and inference runs on Bedrock, Vertex AI, Microsoft Foundry, or an LLM gateway, it delivers the task pane UI, analytics, and telemetry. Your prompts and responses still go only to your inference provider.

The domain does more in an Anthropic API (1P) deployment with Claude account sign-in. There it also handles icon search through Microsoft's icon service, skill downloads, and the WebSocket relay that carries dictation audio.